**I'm new to Zoom Phone. Do I have to finish the SMS setup before I can build anything at all?**

Not unless your integration needs SMS. The Zoom Phone preflight runbook, a checklist in the partner-built Zoom plugin in Anthropic's knowledge-work-plugins repository, makes that item conditional: 10DLC/SMS setup must be complete if SMS is required. The runbook's first step lists two other product prerequisites with no such condition attached. Zoom Phone licenses have to be assigned, and admin access to the Phone settings has to be available. An integration without SMS therefore confirms licenses and admin access, while one that uses SMS confirms all three items before moving on to the app and OAuth checks.